A chat application on the Claude API shows no reasoning text and has since turned thinking off, yet its input bill exceeds what the visible messages suggest. Two rules can explain the gap. Blocks from earlier turns can remain in context and be billed as input even while thinking is off. Each block that remains is also counted at the full length of the original reasoning. Both rules concern kept thinking blocks, including those whose `thinking` text is empty.